Did the list of tool names change, or only the wording inside a definition? That question separates two Claude API preserved-thinking breaks. When templates or state produce new description or schema text under the same names, `prefix_diff.py` prints `tools: X description changed at char N` and the pattern is `tool_schema_changed`. When per-request listing or a mid-session mutation makes a tool appear or disappear after request one, it prints `tools: X added` or `removed` and the pattern is `tool_set_changed`. Both carry the kind `tools_changed`.